A mobile developer has been asked to put video meetings inside her company's Android app, and she wants to know what order the pieces go in before she writes any code. The partner-built Zoom plugin in Anthropic's knowledge-work-plugins repository answers this in its Meeting SDK Android lifecycle workflow, which lays out a core sequence of six steps:

1. App boot with a permissions precheck.
2. SDK initialization.
3. Authentication for SDK access.
4. A request to join or start the meeting.
5. In-meeting event handling.
6. Leaving or ending the meeting, with release and cleanup.

The sequence spans the whole life of a meeting in the app, from launch to cleanup. She can plan her work as six stages in that order, so that the join or start request comes only after initialization and authentication.